`POST /v1/organizations/users/{user_id}/sign_out` on the Admin API (beta) and the **Sign out everywhere** action in claude.ai share a limit for Claude Enterprise organizations: neither stops the member's Claude Code cloud sessions. That holds for sessions on Anthropic's infrastructure and for those in self-hosted environments. Routines that run on a schedule or on GitHub events continue to start new sessions. Work in progress when the request goes out, or work that starts soon after, can fail, while the session itself continues.